**Q: I've litigated in the US for years but have just picked up an English matter. What does the brief-section-drafter skill say a trial witness statement over there has to satisfy?**

The brief-section-drafter skill, in the litigation-legal plugin of Anthropic's claude-for-legal repository, says that PD 57AC applies when the jurisdiction includes England & Wales and the request is for a trial witness statement for the Business & Property Courts, or any CPR-governed proceeding.

As the skill describes PD 57AC, the statement must:

- be in the witness's own words;
- contain no argument;
- identify the documents the witness used to refresh their memory;
- carry the required confirmation of compliance and the legal representative's certificate.